**Q: Okay, so my Claude batch item says it succeeded. Where's the actual answer as a string I can put in a spreadsheet?**

For a `"succeeded"` result from the Message Batches API, the Anthropic Python SDK puts the message at `result.result.message`. Its `content` is made up of blocks, so pick out the first block whose `type` is `"text"`:

```python
for result in client.messages.batches.results(message_batch.id):
    if result.result.type == "succeeded":
        msg = result.result.message
        text = next((b.text for b in msg.content if b.type == "text"), "")
        print(result.custom_id, text)
```

Here `client` is an `anthropic.Anthropic()` instance and `message_batch` is your batch. The `next(...)` expression returns only the first text block, and the `""` argument yields an empty string when the message contains no text block.